**Staying on a model that doesn't support async tools, so the wait tool has to go. Is deleting its `tools` entry all there is to it?**

There's more. For the Messages API error `does not support async tools`, keeping the model means first turning the async calls into ordinary calls that each have one final result. Then remove the wait tool from `tools`, along with every `tool_addition` or `tool_removal` block that refers to it. Earlier wait calls and their results can stay in `messages`.

Removing the wait tool invalidates the prompt cache from the start of the request, not just from an edited message. When converting calls for some other error, take this step only if that error's fix tells you to remove the tool.